**The Sentry plugin for Claude Code: purpose and analysis features**

Sentry is the name of a plugin for Claude Code that appears in the Claude plugin marketplace on claude.com. The listing describes it as a plugin to help with debugging, "including MCP and skill capabilities," and the page showed 38,810 installs.

Its central job is to bring error monitoring and debugging into Claude Code. The plugin connects to the user's own Sentry environment, and from there the user can do three kinds of work: analyze errors from production, investigate stack traces, and identify patterns that run across several issues. All three are done through natural language queries, meaning questions written in ordinary words.

Some of the plugin's features concern groups of issues instead of single errors. The issue-summarizer agent is one of them. It analyzes multiple Sentry issues in parallel, so several issues are examined at once. The listing also names automatic pattern detection across error types as a key feature.

Other features concern causes and priorities. According to the listing, the plugin carries out root cause investigation and pairs it with actionable fix suggestions. The listing further states that the plugin quantifies user impact and prioritizes issues by severity, and it gives the purpose of that ranking as "helping you focus on what matters most."